**Withholding context from an MCP server during sampling**

Honoring a server's request for extra prompt context could, in some cases, mean exposing sensitive information to that server. A Model Context Protocol (MCP) client that reaches this conclusion can limit what it returns, and it owes the server no notice. The permission covers `includeContext`, a field of sampling requests (server requests for LLM completions via the client), which clients MAY alter or disregard. Protocol version `2026-07-28` deprecates sampling, so new implementations SHOULD NOT adopt it.